It feels like whack-a-mole: a kitchen-renovation estimator on `claude-opus-5-5` gets a 400 naming one thinking block as "bound to a different conversation," the developer deletes it, and the same error names another.

Under preserved thinking on the Claude API, a thinking block fails the prefix check when something before it changed. Deleting only the named block isn't enough, because the error then moves to the next invalid one. To clear it by hand:

1. Remove the block the error names, and every `thinking` and `redacted_thinking` block after it.
2. Keep every other block, and send the request again.
3. Never put the removed blocks back.

One exception changes step 1. If the history holds `role: "system"` messages, or two messages of the same role in a row, remove every `thinking` and `redacted_thinking` block in the history.